`~/sandbox-probe` is the file that the test command `touch ~/sandbox-probe` tries to create when you check Claude Code's Bash sandboxing. A working sandbox blocks that write, provided Claude Code was started in a project folder other than your home folder. If the file shows up anyway, delete it first. Next, type `/sandbox` and confirm two things: that sandboxing is turned on, and that the programs the sandbox needs are installed.